**Q: One of my Claude Code teammates has finished its part. What's the clean way to end just that one?**

Ask the lead, your main session, and refer to the teammate by name. If the teammate is called researcher, type:

```text
Ask the researcher teammate to shut down
```

The lead then sends that teammate a shutdown request. It is a request in the literal sense, so there are two possible outcomes. The teammate can approve it and exit gracefully, or it can reject it and give an explanation of why. Don't assume the session has ended until you see which response came back.

Agent teams are experimental (enabled with `CLAUDE_CODE_EXPERIMENTAL_AGENT_TEAMS=1`), and shutdown behavior is one of the areas with known limitations.